Two friends are building a recipe-scaling app. One subscribed to Claude Max three days ago, and the other has had Claude Pro for a year. They heard that subscriptions come with API money, yet neither is able to claim any.

The monthly Claude API credits for subscribers have eligibility rules. Only Max, Ultra, and Team plans qualify, and the plan has to be active and in good standing. A new subscriber can claim after 7 days on an eligible plan. Free, Pro, and Enterprise plans are not eligible.

That explains both cases. The Max subscriber has an eligible plan but needs four more days on it before claiming. The Pro subscriber's year of history doesn't help, since Pro is excluded; he would have to move to an eligible plan, and the 7-day wait for new subscribers counts time on such a plan.